Switching a Claude API request from a fallback list to `fallbacks: "default"` may require a different beta value. Code that passes an array such as `[{ model: "claude-opus-4-8" }]` can run on `server-side-fallback-2026-06-01`, but the scalar form requires the later beta. One value supports both shapes of the server-side refusal fallback parameter: `server-side-fallback-2026-07-01`. Dates must be exact, since the API answers an unrecognized `server-side-fallback-*` string with a 400.

```typescript
betas: ["server-side-fallback-2026-07-01"], // TypeScript; fits array and scalar forms
```